**The part of a cited Claude answer that is excluded from token counts both ways**

One piece of a cited response from the Claude API is uncounted in both directions. Receiving it adds nothing to output tokens, and returning it with the conversation history on a later turn adds nothing to input tokens. It is the readable quotation from the document. The model writes its citations in a standardized internal format, and parsing that format yields the location indices together with this quotation, which is delivered for convenience in the `cited_text` field.